**We skipped a few releases of self-hosted Claude Managed Agents and are still on 0.17.0. The upgrade steps to 0.20.0 list a group of changes labeled "From 0.18.0". We never ran 0.18.0, so we can ignore those, correct?**

No, they apply to you too. The "From" groups are cumulative: you begin with the first one and stop after the one that matches your release. That makes the "From 0.18.0" changes part of the job for 0.18.0 and for every release older than it. On 0.17.0, you make the 0.18.0 changes and then continue with the 0.17.0 changes. Only a deployment on 0.18.0 or later can pass over the older releases' changes and go directly to the "Stop running work" stage. You don't have to install the releases in between.